### Groups and their members: one scope, right?

*I'm planning a Compliance API script that lists each group and then who belongs to it. It seems natural that both calls would sit under the same permission.*

They sit under different ones. The Compliance API divides its read scopes by endpoint family:

| Scope | Endpoint families |
| --- | --- |
| `read:compliance_user_data` | Chats, files, projects, project attachments, sessions, users, and group members |
| `read:compliance_org_data` | Organizations, roles, groups, and effective organization settings |

Listing groups requires `read:compliance_org_data`, while listing group members requires `read:compliance_user_data`, so your script needs both. Only a Compliance Access Key, created in claude.ai by the primary owner or an organization owner, can carry these scopes. A Console Admin API key gets a 403 on either family.